**Self-test: is this Linked billing app ready to submit?**

Work through these cases about publishing a Linked billing app in the Claude Console. Linked billing, a Claude Platform OAuth beta feature, lets customers link their organizations to an app.

**1. The homepage is `https://www.example.com` and a redirect URI is on `login.example.com`. Allowed?**
Yes. Dropping `www.` leaves `example.com`, and redirect URIs may use that hostname or its subdomains.

**2. A redirect URI is on `example.org` instead. Can it ever pass?**
Only if the organization's already-proven domains cover the homepage and every non-local redirect URI. Local URIs on `localhost`, `127.0.0.1`, or `[::1]` are the other exception.

**3. Nobody on the team can edit the homepage domain's DNS. Is that a blocker?**
It is, unless the organization proved the domain earlier. The domain must also be the developer's own, which rules out a hosting service's shared domain.

**4. Where is the homepage entered?**
In the **Prove your domain** checklist step on the app's page, or on the **Appearance** tab.

**5. Domains are fine, but client authentication was left for later. Can the app be published?**
No. It has to be set up first.

**6. How many times is Submit for review clicked?**
Twice. After any unsaved changes are saved, which the Console insists on, the first click on the app's page opens a dialog box. Complete whichever steps it displays: add the TXT record, click **Check**, and click **Continue** at **Proven**; decide on connectors under **Include your connectors**; and select the checkbox for the Linked Billing Beta Terms, which it calls the Linked Billing Terms. The second click submits the app.